An entry under `usage.iterations` in Claude API usage data can represent a summarization call, charged like an ordinary request. That charge is the price of a feature that helps long sessions only: Anthropic's measurements for the platform docs showed about one third off the long run's cost and no saving on the short run, a directional result that is not guaranteed. The feature in question is compaction, the server-side edit that condenses a conversation into a summary and continues from it.